The Per-Protocol (PP) population in Anthropic's clinical-trial-protocol skill covers participants who completed the study per protocol without major deviations. To be included, a participant must have received at least a set percentage of planned intervention doses (≥80% is the example), completed all required efficacy assessments, and had no major protocol deviations affecting efficacy. The skill, found in the anthropics/life-sciences repository, uses PP for supportive efficacy analysis, where it estimates the treatment effect under ideal adherence.